Consider a nightly job that creates a new Claude Managed Agents (beta) session against one team's codebase each time it runs. The repository has to be in the container before the agent starts working, and the later sessions get there sooner. That quicker start comes from the cache the platform keeps for repositories mounted through `github_repository` resources.